No model and no platform was left out when Anthropic dropped the beta header requirement for one Claude streaming feature on February 5, 2026. Developers who had been sending that opt-in header in order to use the feature could omit it from then on, whichever Claude model or platform they used. The feature in question was fine-grained tool streaming.